**Questions and answers on the Enterprise Search `digest` skill**

The `digest` skill belongs to the Enterprise Search plugin in Anthropic's repository anthropics/knowledge-work-plugins. It instructs Claude on how to build a daily or weekly summary of activity from the user's connected tools.

**What goes at the top of a digest?**
Action items do, in every case. The skill says that they should always be listed first because they are the most actionable part of a digest. Its template writes them as a checklist:

```
## Action Items (X items)
- [ ] [Action item 1] — from [person], [source] ([date])
- [ ] [Action item 2] — from [person], [source] ([date])
```

**Should a weekly digest include everything from the week?**
No. For the `--weekly` window, which spans the last 7 days, Claude is told to favor significance over completeness, bringing forward what matters and leaving out noise.

**How much detail does a single item need?**
The standard is set by the reader's next choice. Each item should carry enough context for the user to decide whether to look further, without having to click through first.

**How is Claude supposed to interpret people's names and project references?**
That depends on whether the user has a memory system, which the skill identifies as CLAUDE.md. Where one exists, Claude should use it to decode the names of people and the references to projects that turn up in the gathered activity.